`ZM_RTMS_PORT` and `ZM_RTMS_PATH` configure the webhook server of the Zoom Realtime Media Streams (RTMS) SDK. Both are optional. According to the `zoom-rtms` skill in the partner-built Zoom plugin (anthropics/knowledge-work-plugins), `ZM_RTMS_PORT` defaults to 8080 and `ZM_RTMS_PATH` defaults to `/`. The skill's example keeps the default port and changes the path to `/webhook`.

```bash
# Optional - Webhook server
ZM_RTMS_PORT=8080                      # Default: 8080
ZM_RTMS_PATH=/webhook                  # Default: /
```